Vital signs and physical examination are two entries in Section 8.2 of the clinical trial protocol template in the anthropics/healthcare clinical-trial-protocol skill. For vital signs, such as temperature, pulse, respirations and blood pressure, the template advises carefully considering which, if any, to measure so that only essential data are collected. It also asks for any specific instructions on their collection and interpretation. For physical examination, with examples including height and weight, organ systems, and motor or vision assessment, writers discuss what constitutes a targeted physical examination if that is appropriate.